**Q: So the k12-check-for-understanding skill would treat an item offering both `1/2` and `50%` as having two correct answers, if one of them is the key? And the same for swapped factors?**

Yes to both, with one condition on the factors. This skill from Anthropic's anthropics/k12-teacher-skills repository says that equivalent forms are one answer: `1/2`, `0.5`, `2/4` and `50%` are the same value "wearing four hats", so two of them among the options means two correct answers. It describes factor order as "a convention, not a fact". Because `a × b` and `b × a` are the same number, both are defensible unless the stem, meaning the question text, says which factor names the group count.